`list_tabs` produces a listing whose layout is fixed by the Claude API, which renders it from the `browser_state` tab report your application returns for the browser use tool (`browser_toolset_20260801`). A header line comes first, then one line for each tab, indented by two spaces. Only the active tab's line ends in `(current)`; here that tab is the second one:

```text
Available tabs:
  • tab_id tab-1: "Documentation" (https://example.com/docs)
  • tab_id tab-2: "Pricing" (https://example.com/pricing) (current)
```

When `tabs` is an empty array, Claude receives `No tabs available`.